**Q: Config question: my validator has an "expected issuer" field and an "expected audience" field. What goes in each for Claude Managed Agents?**

Each field takes a different issuer URL. A workload authorization grant (beta, by request) is the JWT Anthropic sends your token endpoint to identify an agent.

- **Expected issuer (`iss`):** an exact match to a customer issuer you stored, meaning the Anthropic URL for the organization that runs the agents.
- **Expected audience (`aud`):** exactly your authorization server's own issuer URL.

```json
{
  "iss": "https://identity.anthropic.com/issuers/iss_abcdefghijklmnopqrstuv",
  "aud": ["https://auth.example.com"]
}
```

Accept `aud` as either a string or an array. An array passes only when your issuer is its sole item, so reject one that also lists other values.